A developer on the Claude API who has no particular model in mind starts from the default, which is Claude Opus 5.6. Teams coming from Claude Opus 5.5, its predecessor, keep the same rates of $4 input and $20 output per million tokens, with cached input read at $0.20 per million. Expect 1M tokens of context and a 128K ceiling on output. There is no way to run this current Opus without thinking, and a request that names no effort level gets `medium`.